**Q: A coworker told me that asking Claude for work in voice mode isn't limited to the phone apps and even runs in CarPlay. Is that true?**

Your coworker is right. The beta for giving Claude tasks in voice mode, announced in Anthropic's Claude changelog on December 11, 2026, is available in Claude for iOS and Android, Claude Desktop, the web, and CarPlay. The feature lets you ask Claude aloud to make a presentation, write a document, or update a spreadsheet, and keep talking while it works. It is in beta on the Pro, Max, Ultra, and Team plans, and the tasks you give Claude count toward your usage limits.